**Testers keep refreshing our page because the agent "froze", but it's really busy running tools. Does Claude Platform have anything for this?**

Progress updates are made for that situation. They are short notes that Claude writes between tool calls about what it found and what comes next. Your app shows each one as a status line, so a long run of tool calls visibly moves from step to step, and no reasoning appears on screen.

Turn them on in the Messages API by setting `thinking.display` to `"updates"` and sending the `thinking-display-updates-2026-08-18` beta with each request. The feature is in beta and needs a supported model, for example `claude-opus-5-6` or `claude-fable-5-2`. It also fits a second case: you switched models, and the notes between tool calls stopped showing as text.